If `gh pr diff` fails or is refused, Claude Code 2.1.329 does not go on to review the pull request when the command was `/code-review <pr number> --fix` or when a pull request URL was supplied; it stops instead. Reviewing an entire branch against the default branch needs no argument at all on most models in that release, which also fixed the lost diff on branches with several commits:

```
/code-review
```